**I've always used `BetaSkill` for the Skill entries in a Messages container. After an SDK upgrade it seems to mean something else. Did it move?**

Yes, the name was reassigned. In the beta Messages types of Anthropic SDK releases that no longer send `skills-2025-10-02`, the container Skill reference is called `BetaContainerSkill`. Its fields are unchanged: `type`, `skill_id`, and `version`. `BetaSkill` now refers to the Skill resource of the Skills API.

The new pair mirrors the non-beta types, where `Skill` is the resource and `ContainerSkill` is the container reference. Rename `BetaSkill` to `BetaContainerSkill` wherever you meant the container entry.

The rename arrives in Python SDK 1.2.0, TypeScript SDK 0.122.0, Go SDK 1.68.0, Java SDK 2.59.0, PHP SDK 0.45.0, Ruby SDK 1.67.0, and C# SDK 12.44.0.